Zero Data Retention (ZDR) covers the Claude Platform web fetch tool, with restrictions applying to Covered Models. The exception concerns `web_fetch_20260209` and later versions, which by default are not eligible for Legacy ZDR or EFS ZDR because they use dynamic filtering (code that trims fetched content). The workaround turns that filtering off through `allowed_callers` on the tool, as in this Python entry:

```python
tools=[{"type": "web_fetch_20260318", "name": "web_fetch", "allowed_callers": ["direct"]}]
```